A 400 error from the Claude API saying that a block is bound to a different conversation means a thinking block failed the prefix check, the comparison of returned thinking with its conversation on models like Claude Fable 5.1. The path at the start of the message locates the first failing block. This is the result to expect when `prefix_mismatch_behavior` is `"error"` (beta header `thinking-binding-controls-2026-08-01`) and a block fails. Success looks different: status 200 and no entries in `input_transformations`, confirming that nothing failed and nothing was dropped.